More than 700 actions is the figure a Claude marketplace listing gives for MakeBox's full toolset for GoHighLevel. They span contacts, conversations, calendars, deals, workflows, emails, social posts, AI agents and other areas. The listing says users get this whole set, billing tools and everything else, with one plugin whose title mentions only billing: Invoices & Payments for GoHighLevel.